**Scheduled agents compared with commands in Claude for Legal**

Plugins in Anthropic's Claude for Legal repository keep track of changing work in two ways. Slash commands run when someone invokes them, while scheduled agents are listed without a slash command. Output of either kind is a draft for attorney review.

**ip-legal** has both for one subject. The ip-renewal-watcher agent delivers a weekly report of intellectual property (IP) portfolio deadlines, and `/ip-legal:portfolio` tracks portfolio deadlines and renewals. Its document checks are commands: `/ip-legal:ip-clause-review` for assignment, license and warranty clauses, and `/ip-legal:oss-review` for open source license compliance.

**litigation-legal** watches the courts. Its docket-watcher agent monitors court dockets for filings and deadlines. Learning the practice is a separate job, done by `/litigation-legal:cold-start-interview`, whose topics are risk, landscape and house brief style.

**product-legal** watches the launch tracker through launch-watcher, which looks for upcoming reviews. The plugin also has a third kind of component: feature-risk-assessment is a skill with no slash command, and it takes a deep look at one feature's risk when launch review flags that feature.

**privacy-legal** lists no scheduled agent in its command reference. Despite its name, `/privacy-legal:policy-monitor` is a slash command, and it keeps the privacy policy current with practice. Beside it, `/privacy-legal:reg-gap-analysis` compares a regulation with current policy and practice as a diff.